**Q: We plan to attach a throwaway AWS KMS key to our production Claude workspace and swap in the real one next month. Any problem?**

Yes, that swap won't be possible. On Claude Platform, attaching a customer-managed encryption key (CMEK) to a workspace is irreversible. Once attached, the key can't be taken off the workspace, and it can't be replaced with a different key. The throwaway key would stay on your production workspace, and deleting it would leave Anthropic unable to recover the data it protects. Attach the key you intend to keep. Before you click **Confirm** on the Data retention page in the Claude Console, check both the workspace selected in the top dropdown menu and the key chosen under **Encryption key**.